**`it's read from outside your working directories, where reads are blocked`**

Claude Code puts this reason in its `Instruction file not loaded` notice when a memory file resolves outside the working directories while the setting `permissions.blockReadsOutsideWorkingDirectories` is on. The file exists, but the session runs without its instructions. To load it, move the file inside the working directories, or move its link target there if it's reached through a link. Start a new session afterward. No action is needed when the restriction is intended.